# Service accounts and the `org:admin` scope in the Claude API

Among the beta Organization endpoints of the Claude API, the service account endpoints share one authentication rule. Each call under `/v1/organizations/service_accounts` requires an OAuth access token that carries the `org:admin` scope, and Admin API keys are not accepted. The token comes from one of two places: a workload identity federation rule, or this command:

```
ant auth login --scope org:admin
```

The rule covers eight operations. Five of them manage the service account itself:

```
POST /v1/organizations/service_accounts
GET  /v1/organizations/service_accounts
GET  /v1/organizations/service_accounts/{service_account_id}
POST /v1/organizations/service_accounts/{service_account_id}
POST /v1/organizations/service_accounts/{service_account_id}/archive
```

In order, these create a service account, list service accounts, retrieve one, update one and archive one. Updating uses `POST` on the same path that `GET` reads from, and archiving is a `POST` to the `/archive` subpath.

The remaining three operations concern a service account's workspaces. A `POST` to `/v1/organizations/service_accounts/{service_account_id}/workspaces` adds a workspace to the service account, and a `GET` on that path lists the workspaces it has. Removing one takes `DELETE /v1/organizations/service_accounts/{service_account_id}/workspaces/{workspace_id}`. An Admin API key does not work for these three either.

Federation rules have a matching removal call. Remove Federation Rule Workspace is `DELETE /v1/organizations/federation_rules/{federation_rule_id}/workspaces/{workspace_id}`, and its path ends in the same `workspaces/{workspace_id}` pattern as the service account version. It too needs an `org:admin` OAuth access token, obtained from `ant auth login --scope org:admin` or from a workload identity federation rule, and it does not accept Admin API keys.